Priya maintains a deployment server that speaks the Model Context Protocol (MCP) and announces finished releases. She asks it for its event types from her terminal, and the command exits `1` with code `events_unsupported`. Her server's logs show no events request.

The MCP Inspector CLI is behaving as designed. The Events extension (`io.modelcontextprotocol/events`) exists only on the 2026-07-28 protocol and later, so the `events/list` and `events/poll` methods need a modern connection. Priya can pass `--protocol-era modern`, or use a catalog entry that sets `protocolEra: "modern"`.

```bash
mcp-inspector --cli https://example.com/mcp --protocol-era modern --method events/list
```

On a legacy connection, both methods fail with exit `1` and `events_unsupported` without sending anything. The same failure occurs when the server doesn't advertise the extension, so if the error persists with the flag set, Priya should check that her server advertises it.